A portfolio manager at a biotech fund keeps receiving drug comparisons that bury the conclusion on page three and quote response rates without saying who was treated. She wants to know what house style Claude is given for this kind of analysis.

The answer is in `asset-comps/references/04-writing-style.md`, a file in Anthropic's GitHub repository anthropics/life-sciences that sets the writing style and citation standards for asset-comps analyses. It tells Claude to write like an industry-trained analyst who presents the facts clearly and completely. Four habits follow. Each section leads with its finding. Figures are exact and appear with their comparator and population. Whatever is unknown is stated plainly. Comparisons go in tables.